With a Slack bot token and a read-only GitHub token in hand, a site reliability engineer named Wen hesitates. She wants to know where those secrets go during installation, and whether the agent will start posting tomorrow before she has checked it.

Setup for the Daily brief quickstart in anthropics/claude-quickstarts takes two commands:

```bash
cp .env.example .env        # put the two tokens in it
agents/setup.sh
```

Inside the script, one `ant apply` creates the agent, environment, memory stores, vault and deployment in her workspace. The script then adds the two credentials to the vault, the container that holds the Slack and GitHub credentials, so no secret ever passes through `ant apply`. It attaches the vault to the deployment and pauses the schedule. Scheduled briefs begin only after Wen unpauses the deployment herself.